The Zoho Analytics MCP connector, listed in the Claude marketplace as Zoho Analytics Cloud, enables AI assistants to interact with business data and analytics using natural language. According to that listing, the connector can access four kinds of material: reports, dashboards, tables and data. The listing describes this access as extending across connected data sources.